The month-end-prep skill in Anthropic's Small Business plugin includes a pagination rule for Xero, because each read through the Xero connector returns one page. It tells Claude to request the month in one call per bank account and one call per document type, and to keep paging until the response says there is no more. The skill's warning is direct: "Do not stop at the first page and call the register complete."